**The four grading methods for a Claude app eval**

An eval for a Claude-powered application is a set of input examples, a way to run the app on each, and a way to grade each output. Four grading methods are available, listed roughly cheapest first. A programmatic check tests the output with code. A pairwise blind comparison has a judge model pick the better of two outputs. A model-graded pointwise rubric has a second Claude call score one output against written criteria. A human spot-check has a person grade a small curated subset by hand.